Priyanka is building a study-helper app on the Claude API. She has been told that her prompts are too loose, but she doesn't know what sort of detail to add, so she keeps pasting in longer descriptions of the app.

There are two main ways to make a prompt for Claude more specific. The first is output quality guidelines, a list of qualities the finished answer should have. The second is process steps, a sequence of specific actions for Claude to follow on its way to the answer.

For a prompt that explains a chemistry concept, Priyanka's guidelines might say "stay under 200 words and include one everyday example." Her process steps might say "first list three common misunderstandings, then pick the most likely one, then write an explanation that addresses it." Professional applications often use both types together.